**Q: Updated the Claude Code extension, reloaded VS Code, chat panel still won't load. Where are the logs, and who gets them?**

Run **Claude Code: Show Logs** from the VS Code Command Palette (`Cmd+Shift+P` on Mac, `Ctrl+Shift+P` on Windows or Linux) and copy the log. This is the step to take once updating the Claude Code VS Code extension to v2.1.309 or later and running **Developer: Reload Window** haven't brought the chat panel back.

Report the issue at https://github.com/anthropics/claude-code/issues. That tracker is public, so read through the copied log and remove anything private from it before you post.